Asana AI Teammates is a product that Asana launched with Claude Opus 4.6 and Claude Managed Agents as its foundation. Its agents work inside Asana alongside human colleagues. Shortly after the launch, Anthropic published a Q&A with Arnab Bose, Chief Product Officer at Asana. The conversation covered his thinking on collaborative agents and the reasons Asana picked Claude as its model layer.